Day-by-day spend for each claude.ai project or project tag value needs only one change to a monthly request. This applies to the Usage and Cost Analytics API's beta grouping by project and project tag, open to Claude Enterprise organizations with access to project tags. Give the time bucket parameter the value `1d`, and each day gets its own rows. That parameter is `time_bucket_width`, written `TimeBucketWidth` in the Go and C# SDKs and `timeBucketWidth` in the PHP and Java SDKs.